Every segment after `client` is a method call, with parentheses, when Java or Rust code reaches Claude Platform's Workload Identity Federation resources through the Anthropic SDK. For OIDC provider registrations, both languages write `client.organization().federation().issuers()`, and for federation rules both write `client.organization().federation().rules()`. They part ways on service accounts, the non-human identities behind federated tokens. Rust uses the underscore form `client.organization().service_accounts()`, whereas Java uses the camel-case form `client.organization().serviceAccounts()`.